When AI Companion's active state or feature set changes during an embedded Zoom meeting, an iOS app hears about it through two Swift methods. One, `onAICompanionFeaturesChanged()`, is the place to refresh the list of available features. The other, `onAICompanionActiveChanged(_ isActive: Bool)`, passes the active state as a `Bool`. According to the partner-built Zoom plugin for Claude, both go in a class implementing the Zoom Meeting SDK's `MobileRTCMeetingServiceDelegate`.

```swift
// Implement delegate
class MeetingDelegate: NSObject, MobileRTCMeetingServiceDelegate {
    func onAICompanionActiveChanged(_ isActive: Bool) {
        print("AI Companion active: \(isActive)")
    }
    
    func onAICompanionFeaturesChanged() {
        // Refresh available features
    }
}
```